**Connectors for genomic research in Claude**

Connectors give Claude access to research databases during genomic data analysis. Users can browse a variety of tools from trusted partners, built for Model Context Protocol (MCP), or they can add custom connectors of their own. One limitation applies: some connectors are only available using Claude for Desktop. Connecting databases is optional for this kind of analysis, while uploading the CSV or TSV datasets is required.